**Recognizing a Message Batch response body**

A JSON body from the Claude API whose `type` is `"message_batch"` describes a Message Batch. The example of such a body carries the batch's `id`, five timestamp fields (`created_at`, `expires_at`, `ended_at`, `cancel_initiated_at` and `archived_at`), a `processing_status` with the value `"in_progress"`, a `request_counts` object and a `results_url`. This set of fields makes up the example 200 response of `GET /v1/messages/batches/{message_batch_id}`, the Retrieve a Message Batch endpoint.